**My MCP App widget needs to tell itself apart from other copies of the same widget in a Claude chat. Where does it get an ID?**

Read it from the host context after connecting. Claude mounts a separate iframe each time it calls a tool that renders an MCP App, and the supersession pattern, in which older copies disable themselves, needs two values from the host. The instance ID comes from `hostContext.toolInfo`. The election key, a `{createdAt, seq}` pair minted by your server, comes from the `toolresult` event.

In TypeScript, with `app` as your `App` instance from `@modelcontextprotocol/ext-apps`:

```ts
await app.connect();
const instanceId = app.getHostContext()?.toolInfo?.id ?? crypto.randomUUID();
```

When the host context has no `toolInfo.id`, the expression falls back to a random UUID, so the widget always has an identifier to broadcast.